**Q: I opened the `.mcp.json` in Claude for Manufacturing expecting entries for NetSuite and Microsoft 365, but only Fusion is there. Is my copy incomplete?**

Your copy is as intended. The Claude for Manufacturing plugin does not declare Microsoft 365, Oracle NetSuite or Infor M3, because those three are connectors you enable in Claude itself. The addresses for NetSuite and M3 are also specific to your account.

Autodesk Fusion is the only system declared in the plugin's `.mcp.json`, and it is set to a local address. Fusion's MCP server runs inside the desktop app on your machine rather than in the cloud. The address is already filled in, though Fusion still needs one action from you in the desktop app's preferences before it will connect.